# Before and after: converting a Go tool runner to streaming

A Go program that uses the Claude SDK's tool runner (beta) to execute tools automatically often starts with `client.Beta.Messages.NewToolRunner` and `runner.RunToCompletion(ctx)`, printing only the final message. Showing output incrementally takes three edits.

**Edit 1: the constructor.** Replace `NewToolRunner` with `NewToolRunnerStreaming`. The arguments keep their shape: a `[]anthropic.BetaTool` slice and an `anthropic.BetaToolRunnerParams` value.

**Edit 2: the driver.** Replace the single `RunToCompletion` call with two range loops. The outer one ranges over `runner.AllStreaming(ctx)` and receives the event stream of one API call per iteration. The inner one ranges over those events. Each loop supplies an `err` that must be checked.

**Edit 3: the event handling.** Use a type switch on `event.AsAny()`. An `anthropic.BetaRawContentBlockDeltaEvent` needs a second switch on `Delta.AsAny()`, which separates `anthropic.BetaTextDelta` (field `Text`) from `anthropic.BetaInputJSONDelta` (field `PartialJSON`). An `anthropic.BetaRawMessageStopEvent` marks the end of a message.

The result, with `client`, `ctx` and the `calculateSum` tool already set up:

```go
runner := client.Beta.Messages.NewToolRunnerStreaming(
	[]anthropic.BetaTool{calculateSum},
	anthropic.BetaToolRunnerParams{
		BetaMessageNewParams: anthropic.BetaMessageNewParams{
			Model:     anthropic.ModelClaudeOpus5_6,
			MaxTokens: 1024,
			Messages: []anthropic.BetaMessageParam{
				anthropic.NewBetaUserMessage(anthropic.NewBetaTextBlock("What is 15 + 27?")),
			},
		},
	},
)

for events, err := range runner.AllStreaming(ctx) {
	if err != nil {
		log.Fatal(err)
	}
	for event, err := range events {
		if err != nil {
			log.Fatal(err)
		}
		switch eventVariant := event.AsAny().(type) {
		case anthropic.BetaRawContentBlockDeltaEvent:
			switch deltaVariant := eventVariant.Delta.AsAny().(type) {
			case anthropic.BetaTextDelta:
				fmt.Print(deltaVariant.Text)
			case anthropic.BetaInputJSONDelta:
				fmt.Print(deltaVariant.PartialJSON)
			}
		case anthropic.BetaRawMessageStopEvent:
			fmt.Println()
		}
	}
}
```

This version prints text fragments and partial JSON as they come and adds a newline when each message stops.